**Q: Can I read what happened in a Claude Managed Agents session from PHP without holding a streaming connection open?**

Yes, poll the session's events with the list call. In PHP SDK 1.0.0+, the beta method `$client->beta->sessions->events->list()` takes the session ID, and `pagingEachItem()` on the result lets you loop over the events one at a time:

```php
foreach ($client->beta->sessions->events->list($session->id)->pagingEachItem() as $event) {
    echo "{$event->type}: {$event->id}\n";
}
```

Every event exposes fields such as `$event->type`, for example `agent.message`, and `$event->id`. Listing works with the SDK's default HTTP client. The streaming Guzzle transporter is only for `streamStream()` calls, which open the live server-sent event stream.